Priya teaches an evening course on building agents in Python. A student asked how a conversation that began with a single prompt could end up dozens of entries long, and she wants a concrete example.

The no-compaction baseline in the Claude Cookbook compaction tutorial (November 24, 2025) provides one. An agent on `claude-sonnet-4-6` handled 5 support tickets through the Anthropic Python SDK's beta tool runner, which drives the tool-use loop. Its message history grew by two messages each turn: 1 on turn 1, 3 on turn 2, 19 on turn 10, and 73 on turn 37. Nothing was removed, because `compaction_control`, the parameter that swaps history for a summary, was not set.

Students on SDK 0.74.1 or later can watch the count in their own runs, where `runner` comes from `client.beta.messages.tool_runner(...)`:

```python
for message in runner:
    messages_list = list(runner._params["messages"])
    print(len(messages_list))
```